For months, Ingrid, a translational scientist, has exported tables from research databases and pasted them into a chat window. Afterwards she struggles to remember which number came from where, and her reviewers keep asking.

Claude for Life Sciences replaces that routine with direct links. It connects Claude to leading platforms and databases in two ways: Model Context Protocol (MCP) connectors, and desktop extensions. Most of the life sciences integrations, such as PubMed, ChEMBL and ClinicalTrials.gov, are connectors. The 10x Genomics and ToolUniverse integrations are Desktop Extensions, used in the Claude Desktop App.

Once a platform is connected, Ingrid types her question in natural language, Claude queries the data, and the response comes back with source citations. Those citations give her an answer when a reviewer asks where a figure originated.